**Q: Just upgraded to Python 3.10. What's a tidy way to branch on Claude batch outcomes and pull out the reply text?**

Use `match/case` on the result type. For the Message Batches API with the Anthropic Python SDK, the success branch reads the message from `result.result.message` and takes its first text block:

```python
for result in client.messages.batches.results(message_batch.id):
    match result.result.type:
        case "succeeded":
            msg = result.result.message
            text = next((b.text for b in msg.content if b.type == "text"), "")
            print(f"[{result.custom_id}] {text[:100]}")
        case "errored":
            print(f"[{result.custom_id}] {result.result.error.error.type}")
        case "canceled":
            print(f"[{result.custom_id}] Canceled")
        case "expired":
            print(f"[{result.custom_id}] Expired - resubmit")
```

The `""` argument to `next` is the fallback when no text block exists. This syntax requires Python 3.10+, and earlier versions use `if/elif` chains instead.